While reading CloudTrail logs, an operations engineer at a bike-sharing company notices activity from Anthropic on the company's AWS KMS key. Some of it lines up with a moment when a colleague merely looked at the key on claude.ai and changed nothing. The engineer wants to know what sets this activity off.

The company uses customer-managed encryption keys (CMEK). On Claude Platform and Claude Enterprise, Anthropic checks the key on three occasions: when someone verifies it, when someone attaches it to a workspace, and when someone views it on claude.ai.

Viewing is therefore enough to trigger a check, which fits the colleague's visit. Each check also adds four expected access-denied errors to CloudTrail, which the engineer can compare against the times of those three actions.